Title, non-infringement, merchantability and fitness for a particular purpose are four named warranties or conditions that contributors to Anthropic's claude-tag-plugins project do not give on the work they submit. The list is not exhaustive: submitted work comes "AS IS", with no express or implied warranty or condition of any kind. Two exceptions apply, namely where applicable law requires it and where it is agreed to in writing. These terms are set out in Section 6, "Support and Warranties", of the project's Individual Contributor License Agreement v2.2.